**`name` and `tags` in a `claude plugin eval` case**

`name` and `tags` are frontmatter fields in the `prompt.md` file of a Claude Code plugin eval case. `name` is the case name. It defaults to the name of the case directory, `--case` globs match against it, and the report keys on it. `tags` defaults to `[]` and holds labels for `--tag` filtering: a case runs if any one of its tags matches. The `claude plugin eval` command requires Claude Code v2.1.269 or later.

```yaml
---
name: summarize-diff
tags: [smoke, git]
---
```